**I'm writing a cost estimator for Claude conversations. How do I classify thinking that I send back as history?**

Sort it by where it came from and what the model does with it:

- **Earlier requests of the turn in progress** (a tool loop, for example): uses the context window, billed as input.
- **Earlier turns, on a model that keeps them** (such as Claude Opus 4.8): uses the context window, billed as input.
- **Earlier turns, on a model that strips them** (such as Claude Haiku 4.5): uses no context window, not billed.

None of these count toward `max_tokens` on the Claude API. For a kept block, estimate from the length of the full thinking, since that's what counts even when the `thinking` text is empty.